Before writing any logic, a backend developer wants to know what order a Claude Code plugin's configuration script should follow. Should it check values first, or decide first whether the plugin is switched on?

The complete example in the parsing-techniques reference of the plugin-settings skill, part of Anthropic's plugin-dev toolkit, gives one ordering. It opens with the interpreter line, shell options and a variable holding the path of the settings file, a markdown file with YAML fields at the top:

```bash
#!/bin/bash
set -euo pipefail

# Configuration
SETTINGS_FILE=".claude/my-plugin.local.md"
```

The path shown is a sample. From there the script uses defaults if the file is absent, or else parses it and validates the values it read. Next it exits if the plugin is disabled. Only at the end does it act on the settings, so validation comes before the check for a disabled plugin.